Managing routines in a Slack channel (creating, listing, editing or disabling them) needs no admin, and a question such as "what routines are set up here?" is one way to see them. Adding Claude to the on-call channel and to every alert channel that should be watched is also open to an ordinary team member, on the condition that the app is already installed in the Slack workspace. The On-Call Kit lists these among the self-service steps for Claude Tag, with the invitation done by typing `/invite @Claude`.